A few days have passed since the retention period ended for the last data sent to a draining Amazon S3 bucket, and some objects are still under `slab/` or `media/`. A Claude Platform organization in the Enterprise Frontier Safeguards (EFS) beta needs those prefixes empty before deleting the storage destination. It removes the leftovers itself, then waits 3 days or more after every removal, since the old versions and delete markers left behind also count until the lifecycle rules clear them. The removal to use is a delete without a version ID.